# How to Draft a First Line for a Claude Prompt

These steps help when writing a prompt for the Claude API. They draw on guidance in Anthropic's "Building with the Claude API" course on Claude Academy, which holds that Claude does its best work when handled like a capable assistant given clear direction, rather than one left to infer the goal.

**1. Choose the action.** Decide what Claude should do and make that verb the first word of the prompt.

**2. Name the product of the work.** State the thing Claude should create.

**3. Add the key constraints.** Be specific about the limits the result has to respect.

The course's meal plan prompt carries all three parts in one sentence:

```text
Generate a one-day meal plan for an athlete that meets their dietary restrictions.
```

From this line Claude learns at once that the action is to generate and that the output is a meal plan. It also learns the constraints: the plan covers one day, it is for an athlete, and it must meet dietary restrictions.

**4. Remove the wandering.** Rough drafts often record the writer's train of thought instead of a task. This one is too vague to use:

```text
I need to know about those things people put on their roofs that use sun - those solar panel things, I think they're called
```

Passing it through the first three steps yields a clearer request:

```text
Write three paragraphs about how solar panels work.
```

**5. Reread as the assistant.** Ask whether a capable person handed only this line would have to guess what you want. If so, make the task more specific before sending the prompt to Claude.